Shared logic that should surround each browser operation Claude performs doesn't have to be copied into each member method. With the beta browser toolset in Anthropic's Python and TypeScript SDKs, subclass the driver (the class that operates the browser) and split your logic around a call to the parent method. The method to override is `execute`. Be aware that doing so makes all members look implemented to the SDK; use `configs` to switch off the unserved ones before running the subclass.

```typescript
class WrappedBrowser extends MyBrowser { // MyBrowser is your driver class
  protected override async execute(
    ctx: BetaToolsetCallContext,
    name: BetaBrowserMemberName,
    input: BetaBrowserMemberInput
  ) {
    // runs first
    const result = await super.execute(ctx, name, input);
    // runs last
    return result;
  }
}
```